**Is it right that the Claude API started out as just prompt in, completion out, with everything else left to the developer?**

Yes. When Anthropic opened Claude to developers in 2023, it kept the API deliberately simple, summed up as "tokens in, tokens out." A developer sent a prompt, Claude returned a completion, and the harness and underlying infrastructure were the developer's to build. The API grew steadily richer over the years, but the contract underneath never changed: one request, one model turn, and the application decides what happens next. For a long time that was enough for work that fits in a single turn, such as summarizing a document, classifying a support ticket or rewriting a block of text.